# Questions and answers: the content-capture check in Claude Desktop on 3P

**What does the check tell me?**
It shows whether a device running Claude Desktop on third-party (3P) sends what people type and the inputs of Claude's tools to your OpenTelemetry Collector. You send a test prompt, `Run this command: echo laptop1-capture-check`, in a new task or new Code session, approve the command if asked, and look for it in the log files that the collector stores. Swap `laptop1` for a new name of letters, digits, and hyphens on each check, in both the prompt and the search.

**When and where do I search?**
Give it about ten seconds after Claude replies, then use a terminal on the collector's host:

```bash
grep -rohE '(prompt|tool_input)"[^}]*laptop1-capture-check' \
  /var/log/claude-otlp | sort -u
```

**My collector writes to an S3 bucket. What changes?**
Make an empty folder and download into it the files written since you sent the prompt. Point the `grep` command at that folder in place of `/var/log/claude-otlp`, and delete the folder afterward.

**How do the result lines map to settings?**
The first word identifies a category of the `otlpContentCapture` key. `prompt` at the start of a line means `userPrompts` is on, and `tool_input` at the start means `toolDetails` is on.

**I set a category, but its line never appears. Now what?**
Review `otlpContentCapture`, restart Claude Desktop, and repeat the check with a new name.

**What if the stored files did not grow at all?**
Look at `otlpEndpoint`, the key that holds the collector's address, and read the collector's own log.